Each write request to Claude API organization webhooks (beta) encrypts a particular set of values when the default workspace uses a customer-managed encryption key. A create request, `POST /v1/organizations/webhooks`, encrypts all three: `name`, `description`, and the signing secret. An update, `POST /v1/organizations/webhooks/{webhook_endpoint_id}`, encrypts `name` and `description` no matter which field it changes. A call to `POST /v1/organizations/webhooks/{webhook_endpoint_id}/regenerate_signing_secret` is the one that encrypts the signing secret of an existing endpoint.